**Why new threads appear only as others finish**

A client watching a large workflow run in Claude Managed Agents (beta) may notice that thread creation stalls, then continues whenever a thread completes. The session's child-thread limit isn't the cause, since threads belonging to a run (the execution of a program the agent wrote) are exempt from it. The behavior matches the limit on threads working at once in one run, which is 64, a figure the API does not guarantee.